**Q: Before I click Disconnect on a Slack workspace, what exactly gets wiped, and can support restore it?**

Disconnecting a workspace from Claude Tag can't be undone. Anthropic begins deleting as soon as you confirm, and the job finishes in the background. It removes:

- The workspace's sessions and transcripts, including direct-message conversations members had with Claude in that workspace
- Memory at the channel, workspace and direct-message levels
- Routines created in its channels, plus artifacts published from those channels
- Its scopes (the workspace and channel settings), with their instructions and bundle bindings
- The links between members' Slack accounts and Claude accounts

Two things survive: bundles, which belong to your Claude organization, and routines that people set up in one-to-one direct messages.